# Worked example: renaming and copying a workbook used with Claude for M365

Priya opens `forecast.xlsx` in Excel and opens the Claude task pane. At that moment Claude for M365 writes `claude.fileId`, a random identifier, into the workbook as an add-in setting. It does the same in PowerPoint and Word files.

She asks Claude about the figures. The conversation is saved on her device in the IndexedDB database `claude-chat-history`, with its title, timestamps, the document content Claude read, the name, type, and size of any file she attached, and the workbook's file path or URL. That history is scoped to her, her organization, and Excel.

**The next day,** she opens the pane in the same file. The identifier lets the add-in recognize it and reopen her most recent conversation there.

**She then uses Save As** to create `forecast-v2.xlsx`. The copy carries the same `claude.fileId`. In the copy, the pane offers the earlier conversation instead of reopening it. The same happens with the original file under a different name or in a different folder.

**She sends the copy to a colleague.** Besides `claude.fileId`, the workbook may hold a second setting, `Office.AutoShowTaskpaneWithDocument`, which asks Office to open the Claude task pane when the document opens. Microsoft supports that automatic opening only for add-ins that are centrally deployed or sideloaded, and only for people who already have that add-in, so a colleague without it does not get automatic opening.

Neither setting holds user information or conversation content, so neither carries Priya's transcript to the colleague. Office stores both in the file with a reference to the add-in, which means they move with the shared workbook and the file shows that the add-in was used with it.